**Turning Claude's search terms into a Python list**

Priya is building a gift finder for an online toy shop. She asks Claude for search terms, and her home-made code splits the reply on commas, which breaks whenever the wording shifts.

The Claude Cookbook's retrieval-augmented generation (RAG) tutorial for Pinecone, published February 18, 2024 and written in Python for claude-2.1, avoids string splitting. Its prompt asks Claude to output only valid JSON with one property, `"keywords"`, holding a list of strings. That prompt ends with an opening brace after `Assistant:`, so the code puts the brace back on the front of the reply before parsing:

```python
import json

keyword_json = "{" + get_completion(create_keyword_prompt(USER_QUESTION))
data = json.loads(keyword_json)
keywords_list = data["keywords"]
```

Here `get_completion` and `create_keyword_prompt` are the tutorial's helpers for calling claude-2.1 and building the prompt. After `json.loads`, `keywords_list` is an ordinary Python list that Priya can loop over.